**The `--kill-session-after-min` grace window: release rules**

The grace window opens when a session reaches the `--kill-session-after-min` limit on a Claude Code self-hosted runner, v2.1.260 or later. During it:

* A session waiting on its user is released.
* A session whose turn has ended and that holds only background tasks is released after the runner waits up to 60 seconds for them.
* A running turn is allowed to finish, or to next wait on its user, before release.

A released session resumes at its user's next message from a fresh clone, without unpushed work. Self-hosted environments are in public beta on Team and Enterprise plans.